**Q: Our MCP server can't get a public URL. Is Claude off the table?**

No. A Model Context Protocol (MCP) server that can't have a public endpoint is one of the cases that MCP tunnels are meant for. An MCP tunnel gives Claude a path to a server inside your private network, so Claude can use the server even though it has no public endpoint. The tunnel's connections begin on your side of the network, which means no inbound firewall rules are required.

Check which product you need it in. Claude Enterprise offers MCP tunnels for members working in claude.ai. Claude Platform has them in research preview for apps and agents built with the Messages API or Claude Managed Agents.